**Design note: fallback in a multi-agent application on Claude Fable 5**

*Context.* The application runs an orchestrator and several subagents in one session, all calling Claude Fable 5 through the Claude API. Fable 5's safety classifiers are deliberately conservative and sometimes block benign technical work, returning `stop_reason: "refusal"`. Fallback means retrying such a turn on Opus 4.8, either with the server-side feature (native Claude API and Claude Platform on AWS) or with the Anthropic SDK's client-side middleware.

*Decision 1: configure every agent.* The fallback cannot be enabled for an account or a session as a whole; it must accompany each API call. Configuring only the orchestrator would leave subagent calls uncovered, and an uncovered call returns a refusal instead of being retried on Opus 4.8. The calls of every agent and subagent therefore carry the fallback configuration.

*Decision 2: treat fallback as a per-agent event.* When one agent is refused, that agent alone moves to Opus 4.8 while its peers stay on Fable 5. No component may assume that one agent's fallback applies to the whole session. Claude Code works the same way: only the sub-agent that hits a refusal falls back to Opus, and the rest of the session continues on Fable 5.

*Decision 3: record the serving model per turn.* A single session can contain turns from both models, although every agent asked for `claude-fable-5`. Analytics keyed on the requested model would be wrong each time a fallback is used. Our serving-model metrics are built from `usage.iterations` in the final usage record, which is the reliable per-turn check.